**The written-out cost estimate**

A written-out cost estimate for a Claude app's eval lists every input to the total, so each assumption can be inspected. It follows this pattern:

```
Pilot: M cases, median ~Xin / ~Xout tokens (range Xlo-Xhi).
At <model> prices ($A/MTok in, $B/MTok out): ~ $C/case (range $Clo-$Chi).
Full run = N cases × R reps × $C ~ $Y (range $Ylo-$Yhi), ~Z minutes.
```

M is the size of the pilot (trial) run, MTok means one million tokens, C is the cost per case, and R is repetitions per case.